**Finding a snoozed or changed spend limit in the compliance feed**

Snoozing an org-level spend limit, removing the snooze, or changing the amount all produce the same entry in Claude's compliance activity feed at `GET /v1/compliance/activities`: `platform_spend_limit_updated`. Setting up a fixed-dollar limit for the organization is `platform_spend_limit_created`, and taking one away is `platform_spend_limit_deleted`. Edits to who gets alerts, meaning email addresses and role targets, are logged as `platform_spend_limit_alert_emails_updated`. Buying prepaid credits is recorded under `platform_prepaid_credits_purchased`.